A research agent that compiles market briefs through the Claude API sometimes runs far too long, so its developer adds a cap that ends runaway tasks. The typical wait barely moves, and she considers throwing the cap out.

That would apply the wrong test. In a measured latency search, which weighs many speed changes on an eval, a change is marked "kept" when it did its job on the workload, and the job depends on the kind of change. An ordinary change must shorten the wait on the chosen metric. A change that is a limit is judged differently: quality must have held, and the record shows how many tasks the limit ended and what the new worst case is. She scores her cap on those terms, and notes, as for any kept change, whether it costs quality or money.